In its Claude marketplace listing on claude.com, Transactional Email & Deliverability - Automations.app is described as a plugin that troubleshoots delivery as well as drafting messages. The listing says it diagnoses missing emails, bounces, SPF, DKIM, and DMARC. It also says the plugin plans a safe migration from one email provider to another.